# Questions and answers: defaults on Claude Sonnet 5.6

**What happens if a Claude API request to `claude-sonnet-5-6` says nothing about thinking?**
It runs with adaptive thinking, as every Claude Sonnet 5.6 request does. Omitting the `thinking` field and sending `thinking: {"type": "adaptive"}` are both valid ways to use it. Developers working in the C# or Go SDK will see the field named `Thinking`.

**Can thinking be switched off for simple requests?**
No. Claude Sonnet 5.6 doesn't allow thinking to be disabled. Code that ran with thinking off on Claude Sonnet 5.5 should use adaptive thinking at `low` effort instead.

**Which effort level applies when none is set?**
Claude Sonnet 5.6 uses `medium`. That is a change from Claude Sonnet 5.5, where the default is `high`.

**An agent's interface used to show short updates while tools ran. Why is it blank now?**
Those are progress updates, which the model produces between tool calls. On Claude Sonnet 5.6 they come back empty by default. The API raises no error for this, so an interface that displays them can go blank unnoticed until someone updates how the code reads responses.

**Is there a way to find problems like these before changing any code?**
Yes. Give Claude the following command:

```text
/claude-api list what breaks moving to claude-sonnet-5-6. Don’t edit code.
```

It has Claude check what would break in the move to Claude Sonnet 5.6, and its second sentence tells Claude to make no edits. Developers on a cloud platform should also check that platform's model ID and setup first, before updating their code.